Business rules that look wrong are confirmed or corrected by a person, whose answers carry through to both the plan and the build. In the Code Modernization plugin for Claude Code this happens in `modernize-review <name>`, or card by card in `/modernize-review-pane` when the live pane is on. The rules under review come from `modernize-extract-rules <name>`, which expresses them as testable Given/When/Then cards, cites the legacy code by `file:line`, and has a second agent re-check every one.